**Reading a `federation_rule_workspace_deleted` object**

A JSON body whose `type` is `"federation_rule_workspace_deleted"` reports a successful request to disable a workload identity federation rule for a workspace. Alongside the type come the rule's tagged ID in `federation_rule_id` and, in `workspace_id`, the tagged ID of the workspace that the delete request named. Removal is idempotent, so the request succeeds even when the rule had been disabled there earlier. This object is the 200 response of the Claude API's beta Remove Federation Rule Workspace endpoint.